**My team runs one customer service agent, and another group at our company is orchestrating several research agents together. Are there principles that apply to both of us, or are these separate worlds?**

The same principles apply to both, according to Anthropic's guide "Building effective AI agents". It names almost exactly your two cases: whether an organization deploys a single customer service agent or orchestrates multi-agent research systems, the guide says its "North Star", or guiding aim, must be three things. The first is modular designs. The second is comprehensive observability. The third is clear success metrics that connect directly to business outcomes. Anthropic states these as requirements at both ends of the scale, so your single agent and the other group's multi-agent system are held to one list.